A patient advocate reviewing a draft study worries that its description of what participants might gain sounds like a promise. In the clinical-trial-protocol skill from Anthropic's anthropics/healthcare repository, the instructions for Known Potential Benefits (Section 2.3, part B) tell Claude to be realistic, and they allow the statement "No guarantee of benefit; participants may receive placebo".

Immediate potential benefits in the skill include symptom improvement, with the symptoms, magnitude and timeframe specified; potential disease control or regression; access to a novel intervention; and monitoring benefits, meaning close study team monitoring, regular assessments and study-related care access. Long-range potential benefits include the potential for a durable response or long-term disease control, potential improved quality of life, reduced need for other treatments, and a contribution to generalizable knowledge for future patients. Each part has a target of about 20 lines.